**Q: Can Claude do the Claude Sonnet 5.6 upgrade for me? Ideally I'd see what fails before anything touches my repo.**

Claude can help with both through the `/claude-api` command. To check what would break on Claude Sonnet 5.6 without changing your code, run:

```text
/claude-api list what breaks moving to claude-sonnet-5-6. Don’t edit code.
```

When you are ready for Claude to migrate an existing project, run:

```text
/claude-api migrate this project to claude-sonnet-5-6
```

The first prompt asks only for a list of breakages and tells Claude to leave the code alone. The second asks Claude to move the project to `claude-sonnet-5-6`, the Claude Sonnet 5.6 model ID on the Claude API.